**503 `overloaded_error`: what happened to the request**

A 503 `overloaded_error` on a customer-billed request in Claude Platform linked billing (beta) tells you that the Claude API couldn't confirm whether it can bill the customer. As a result, it neither served the request nor billed it. The error isn't limited to customer-billed traffic. A request that doesn't bill a customer receives it too if the Claude API can't read your organization's billing settings. Retry with backoff, and wait at least as long as any `retry-after` header says.